Your own summarizer is the alternative to the Claude API's beta compaction features. It runs in your code, so it uses no beta header and no parameter. In exchange, you write the summarization call, its prompt, and the history rewrite, and you send the summary back as a message of your own. Choose it when you already run a summarizer and it replaces the whole history with the summary.